**Changing part of a registered identity provider's settings**

An organization that wants to rename a trusted external OIDC identity provider in the Claude API, or adjust one of its settings, does not have to resend the whole record. These providers are called federation issuers, and they accept partial updates: all body parameters are optional. The issuer's ID, for example `fdis_01SDCCSbTxrXDpWc1phhtcfK`, goes in the URL as `federation_issuer_id`, and the request is a POST to `/v1/organizations/federation_issuers/{federation_issuer_id}`. This endpoint is named Update Federation Issuer. It takes an `org:admin` OAuth token, and archived issuers are excluded.